Teams that keep their fields `private` can still offer them as tool parameters in the Anthropic Java SDK. When a class is passed to `addTool` on the beta `MessageCreateParams` builder, a non-`public` field or getter method enters the parameter schema once it is annotated with `@JsonProperty`. Explaining what a parameter means is a separate task, handled by the similarly named `@JsonPropertyDescription`.

```java
static class FindOrder {

    @JsonProperty
    private String orderNumber;

    @JsonPropertyDescription("The store where the order was placed")
    public String store;
}
```